**Moving to Claude Opus 4.8: can I keep temperature and budget_tokens?**

*I've always set `temperature` and a thinking budget, and assumed they carry over unchanged.*

These are breaking parameter changes, and `/claude-api migrate` treats them that way. That subcommand of the `claude-api` skill, bundled with Claude Code, updates code for a newer Claude model. For Claude Opus 4.8 and Claude Opus 4.7 it removes `temperature`, `top_p` and `top_k`. It also converts the budget-based thinking setting to adaptive thinking.

Before:

```text
thinking: {type: "enabled", budget_tokens: N}
```

After:

```text
thinking: {type: "adaptive"}
```

These two are examples of the breaking parameter changes a migration covers.